**Field guide to Pathology Explorer feature names**

Pathology Explorer is the Owkin AI agent that Claude reaches through the Owkin connector, a remote connector intended for Research Use Only. It describes H&E pathology slides with slide-level features whose names follow templates. The placeholder `{cell_type}` stands for one of six types: cancer cells, eosinophils, fibroblasts, lymphocytes, neutrophils or plasmocytes.

| Question about the slide | Feature | Meaning |
|---|---|---|
| How many cells? | `count_{cell_type}` | Total cells of that type detected in the slide |
| How dense overall? | `global_density_{cell_type}` | Density of that type per unit area of tissue |
| How large are the nuclei? | `mean_area_{cell_type}` | Average area of that type's nuclei |
| How round are the nuclei? | `mean_circularity_{cell_type}` | Average circularity of that type's nuclei |
| How long is the nuclear outline? | `mean_perimeter_{cell_type}` | Average perimeter of that type's nuclei |

All five features are provided for every one of the six cell types. The first two belong to the count and density group, and the three that begin with `mean_` are the morphological features of the nucleus.

Count and global density are easy to confuse. The count is a total for the slide, while the global density relates that cell type to a unit of tissue area.

These features come from the agent's automatic detection of cell types in pathology images. Researchers also use the connector for spatial analysis of tumor micro-environments and for validating hypotheses through cohort-level survival analysis, where a specific cell density can serve to split patients.